In Enterprise Frontier Safeguards (EFS), a beta from Anthropic, eligible organizations that use Claude's most capable models get Zero Data Retention (ZDR), meaning Anthropic doesn't retain their prompts and responses. EFS has two parts. The first is customer-owned storage, where Sealed Safety Data is written. The second is review of Safety Cases by people at the organization. Coverage extends to Messages API requests in a workspace configured for EFS. It stops short of data that Claude Platform features store for their own use.